`temperature`, `top_p`, and `top_k` each trigger a 400 error when they are set in a request to Claude Sonnet 5.5 (model ID `claude-sonnet-5-5` on the Claude API). Setting just one of the three is enough for the request to fail. Code that targets Claude Sonnet 5.5 should leave all three parameters out of the request.